**`the database ended a migration's wait for {lock}`**

`the database ended a migration's wait for {lock}`, when it repeats in the migration log of self-hosted Claude Managed Agents, means another transaction is blocking the migration. A repeated `a migration still waits for {lock}` means the same. Let that transaction finish if you can, since ending it discards its uncommitted work. To end it, use the `pid` from the log line:

```sql
SELECT pg_terminate_backend(<pid>);
```

If the line has no `pid`, get one from `pg_blocking_pids(pid)` on the waiting migration's row in `pg_stat_activity`. Run `helm upgrade` again after the migration's Job finishes or fails.